**Q: Claude Code showed a message naming a model and saying auto mode "cannot determine the safety" of my command. Does that mean the command was flagged as dangerous?**

The message means something else: a classifier request failed. In Claude Code's auto mode, a classifier model reviews actions before they run, and this message appears when a request for that review doesn't succeed. It is also separate from the message that reports auto mode as unavailable.

Such a failure is usually transient. Amazon Bedrock is the exception to watch for, because there the failure can keep repeating until your account can invoke the model named in the message. If you're on Bedrock and it recurs, check whether your account can invoke that model.